A data refresh in the Claude Enterprise Analytics API can reassign recent cost and usage. Activity that a report grouped by `product` first returned under `product: null` later gets its product, and its user if it has one. A pipeline that pulls the same recent days a second time should therefore overwrite the rows it stored for those days. Merging would keep the old `product: null` row next to the newly attributed row, and the same cost would be counted twice.